**Q: What made comprehension tutoring hard for Amira Learning to build?**

A: Two demands had to be met together, according to Anthropic's case study on the company. Amira Learning needed AI that could engage students in sophisticated educational conversations about the texts they read, and it needed that AI to keep strict safety standards for young learners. Meeting both meant intersecting cutting-edge technology with deep pedagogical expertise, that is, expert knowledge of how to teach. The company used Claude to add these comprehension features to Amira, its AI reading assessment and tutoring technology.